Dev keeps the pass/fail checks for his CSV analysis skill in a separate notes file, and he keeps losing track of which check belongs to which test prompt.

In Agent Skills evals, such checks are assertions, verifiable statements about the output, and they live with the test case. Each test case in `evals/evals.json`, inside the skill directory, gets an `assertions` array of strings next to `id`, `prompt`, `expected_output` and `files`. Dev moves his notes there after seeing the first round of outputs:

```json
{
  "skill_name": "csv-analyzer",
  "evals": [
    {
      "id": 1,
      "prompt": "I have a CSV of monthly sales data in data/sales_2025.csv. Can you find the top 3 months by revenue and make a bar chart?",
      "expected_output": "A bar chart image showing the top 3 months by revenue, with labeled axes and values.",
      "files": ["evals/files/sales_2025.csv"],
      "assertions": [
        "The output includes a bar chart image file",
        "The chart shows exactly 3 months",
        "Both axes are labeled",
        "The chart title or caption mentions revenue"
      ]
    }
  ]
}
```